Three minutes was the average conversation length, though many conversations ran past 30 minutes. Altogether, users held over 1 million distinct conversations adding up to nearly 2 million minutes. Anthropic's customer case study gives these engagement figures for EVI, Hume AI's voice-to-voice platform, and links them to the integration of Claude with that platform.